A bootcamp instructor, Gwen, has a sticky note on every lab machine asking students not to submit problem reports from inside Claude Code during exercises. Students forget, and she would rather remove the option than keep reminding them.

The lab connects through the Claude API, where Claude Code's `/feedback` reports are on by default. Running `/feedback` sends Anthropic a copy of the conversation history, including code. Gwen can disable these reports with an environment variable set to 1:

```
DISABLE_FEEDBACK_COMMAND=1
```

The variable can be checked into `settings.json` as well. It is specific to feedback reports. Usage metrics have `DISABLE_TELEMETRY=1`, error reports have `DISABLE_ERROR_REPORTING=1`, and the "How is Claude doing this session?" survey has `CLAUDE_CODE_DISABLE_FEEDBACK_SURVEY=1`. On Amazon Bedrock, Google Cloud's Agent Platform, Microsoft Foundry and Claude Platform on AWS, `/feedback` reports are off by default.